Staff across an office report that their desktop app began failing at the same hour. The IT manager suspects a colleague pointed it at a different host.

The Claude Desktop deployment configuration tells members' desktop apps which inference provider to use and which desktop policies apply. When an administrator creates or replaces it, the Compliance API's activity feed records `claude_desktop_deployment_configuration_updated`.

```http
GET /v1/compliance/activities?activity_types[]=claude_desktop_deployment_configuration_updated
```

The event records the resulting provider, status and version. It also shows which endpoint settings changed, with the host names they pointed at before and after, which answers the manager's question. It further notes which settings that run or read something on members' machines changed, and which non-URL provider, project, account or client settings changed. The configuration content itself is not recorded in the event.